# Reference: bringing Claude back to a Slack thread in Claude Tag

Claude Tag runs a session for each Slack thread that Claude works in. Three messages can resume a quiet thread, and they have different effects.

## A plain mention

Mention `@Claude` when the thread shows a notice ending `stopped Claude's response in this thread. Mention @Claude to pick up again.` Claude posts that notice after someone selects **Stop** on the working indicator. The session is still intact, and the mention continues it.

## `@Claude !unmute`

Send this command in a muted thread. The thumbs-down button under one of Claude's replies mutes the thread, and Claude marks it with a notice that begins `:mute: Claude is muted in this thread`. An @-mention of Claude in that thread brings it back as well.

## `@Claude !restart`

Reserve this command for a stuck session, where Claude showed a working indicator, never replied, and posted neither notice above. It archives the session and starts a fresh one that rereads the thread, after which a follow-up message there gets an answer. Opening a new thread and restating the request also works.

**Warning:** a restart abandons whatever the session was in the middle of, with no way to resume it. Because a silent session may still be busy with a long task, use `!restart` only as a last resort.

## After a restart

Should the same request stall again on the fresh session, send feedback from that thread, which lets Anthropic investigate.